**Q: My agent uses server-side web search with `compaction_control` turned on, and it summarizes far earlier than the conversation length justifies. Did I misconfigure it?**

You may be hitting a known limitation. As of the Claude Cookbook guide from November 2025, automatic context compaction in the Anthropic Python SDK, which `compaction_control` enables for `tool_runner`, does not work optimally with server-side sampling loops, and server-side web search tools are an example of those.

The cause is token counting. Cache tokens accumulate across the sampling loops, so compaction can trigger prematurely, based on cached content rather than the actual conversation history.

The guide's advice was to avoid this SDK compaction for server-side sampling workflows until the limitation is addressed. The feature works best with client-side tools and standard agentic workflows with regular tool use.